**Q: If I tell Anthropic's employment-legal termination-review skill that I haven't seen a lawyer yet, what's in the brief it hands me?**

For a user whose Role is Non-lawyer, the skill's attorney brief has seven parts. It opens with the employee, jurisdiction, reason and planned date. Next come all the high-risk flags the review surfaced, with detail, and the jurisdiction-specific findings on final pay, PTO, required notices and mass-layoff rules, along with where they were cited from. The severance and release analysis follows, including any older-worker-protection angles under OWBPA, the federal law that sets release requirements for employees 40 or over. The brief ends with open questions, what could go wrong (the claim theory the fact pattern supports), and what to ask the attorney.